**Claude Code says "hooks path escapes plugin directory" and prints a long absolute path ending in `hooks/hooks.json`. That's a file in my marketplace plugin. What happened to it?**

Claude Code skipped it. A full path to one of a marketplace plugin's own files means Claude Code couldn't confirm that the file is inside the plugin or, for a plugin in a local marketplace, inside that marketplace. The component name at the start depends on the file:

* `hooks` for `hooks/hooks.json`
* `monitors` for `monitors/monitors.json`
* `skills` for a `SKILL.md` at the plugin root

Here is the message for a hooks file that resolves outside both the plugin and its local marketplace:

```text
hooks path escapes plugin directory: /home/user/my-marketplace/my-plugin/hooks/hooks.json — it resolves to /home/user/dotfiles/hooks.json, outside the plugin directory and its marketplace directory
```